**How to redact one entry in a memory's history with the Claude API**

Once the Claude API has recorded a change to a memory as a memory version, redaction is the only operation that can alter that entry. To perform it, send a POST to the version's path with `/redact` appended, filling in the ID of the memory store and the ID of the version:

```
POST /v1/memory_stores/{memory_store_id}/memory_versions/{memory_version_id}/redact
```

This route is in beta, and its name is Redact a Memory Version.